# Batch API Questions and Answers for Claude Platform Teams

**How big is the discount, and what does it cost me?**
Every token in a request sent through the Batch API on Claude Platform costs 50% less. The price is timing: results can arrive at any point within 24 hours.

**My requests already use prompt caching. Does batching still help?**
Yes. Prompt caching lowers the cost of context that repeats across requests, and the batch discount applies to cached tokens as well as uncached ones.

**Which requests belong there?**
Ask whether anybody is waiting for the answer. If nobody is, send the request through the Batch API. If somebody is, leave it on the interactive path. Sorting traffic this way lowers spend and leaves quality untouched.

**How does it rank against other savings?**
A free lever is one that cuts spend without giving up quality. For agent work that runs unattended, batching is the second-largest of these, behind prompt caching. Evaluation runs, backfills and scheduled jobs are the typical cases. An agent that triages bug reports on a recurring schedule is one such job.

**Can I stack it with my other cost measures?**
Most of them, yes. Three things do not combine with batching:

- fast mode
- message threads
- Claude Managed Agents sessions

**My nightly job runs as a Claude Managed Agents session and nobody watches it. Do I get the discount?**
No. The job passes the test of having no one waiting, but batching does not combine with Managed Agents sessions.